**`client.messages().batches()` in the Claude API Rust SDK**

`client.messages().batches()` is the entry point to the Message Batches API in the Claude API Rust SDK. The handle it returns provides four methods: `create` submits a collection of requests as one batch, `retrieve` fetches the batch's current state by ID, `results` opens the stream of per-request outcomes, and `cancel` cancels a batch by ID.

```rust
let batches = client.messages().batches();
let mut batch = batches.create(requests).await?;
batch = batches.retrieve(&batch.id).await?;
```